**Gaming and surface fixation as reasons to grade with code**

Two risks come with letting a model score the outputs of a Claude application: the score can be gamed, and the grader may latch onto how an answer looks on the surface. Neither cancels the convenience of LLM graders, whose verdicts are reasonable most of the time. Together they settle the choice whenever an eval has both methods available for the same quality. In that situation the grade should come from a programmatic check, meaning code that tests the output directly.